A developer building an internal security dashboard for a car-rental company fetches each new Access Transparency event from the Activity Feed and immediately asks for proof that it is in the signed record. Now and then the request returns `404`, and the dashboard turns red.

The record is the transparency log (beta), read through the Compliance API, and the request is for an inclusion proof, which shows that an event is committed in the log. Such a proof depends on a checkpoint, a signed statement covering the event's position. A `404` for a freshly served event occurs because the event was served moments before that checkpoint was published.

A covering checkpoint follows shortly, so the dashboard should retry after a short delay. The case to escalate is an event whose proof is still unavailable a day later.